The TRES GraphQL API, which the TRES Finance plugin for Claude Code calls through the TRES MCP, accepts variable keys only in camelCase and rejects snake_case. The plugin's `tres-data-collection-commit` skill states this rule for all variable keys and gives `balancesOnly` and `internalAccountIds` as examples. Both appear in the variable declarations of the `triggerCommit` mutation, which starts on-chain data collection:

```graphql
mutation TriggerCommit(
  $balancesOnly: Boolean
  $internalAccountIds: [ID]
) {
  triggerCommit(
    balancesOnly: $balancesOnly
    internalAccountIds: $internalAccountIds
  ) {
    status
    message
    commitId
  }
}
```